**How to bring teammates into a private Claude project**

These steps apply to classic projects on Claude Team and Enterprise plans where project sharing is enabled.

1. Open the project and click "Share" to the right of its name.
2. Add people from your organization by name or email address. To invite many at once, copy a list of email addresses and paste it into the Add people or groups field.
3. Choose a permission level:
   - **Can view** allows a member to see the project's contents, knowledge and instructions and to chat in the project, without the ability to edit it.
   - **Can edit** allows a member to change instructions and knowledge, update member settings and actively contribute. On Enterprise plans it also allows adding project tags. Everyone in the organization can see tag names and values, so leave sensitive information out of them.

Each person you add gets an email that tells them about the project and their permission level. The project then shows up under the "Shared with you" tab of their Projects section.

Your invitation covers the project and its knowledge base. It does not expose your own chats, which stay private unless you share them. If a new teammate should read one of your conversations, share it as a separate step:

1. Click "Share" in the upper right corner of the chat.
2. Click "Share" in the pop-up, which creates a shareable link.

That link is a snapshot holding every message sent before you shared, artifacts included. Anything you send afterward remains private by default.